**Pausing Claude until a person approves**

Gating a release requires holding an action until a particular person signs off, which is more than an automatic yes or no. A hook, a script run ahead of Claude's action, offers that as a third verdict: besides allowing or blocking, it can ask. The same mechanism serves earlier stages as well, for instance refusing changes to migrations and infra without a change ticket while building, or keeping the agent away from test files while it fixes something in testing. Anthropic's "The AI-native SDLC playbook" covers this in its play called "Hooks as approval gates".